**How do I page through an MCP server's task list?**

*I'm implementing `tasks/list` from the MCP Tasks proposal, SEP-1686. If my server has thousands of tasks, do I return all of them at once?*

You should paginate. SEP-1686 (created 2025-10-20) says the receiver, meaning the party that accepted the task-augmented requests, SHOULD use cursor-based pagination to cap how many tasks one response holds. Whenever more tasks remain, the response MUST carry a `nextCursor`. The request has a single optional parameter:

```typescript
{
  cursor?: string; // Optional cursor for pagination
}
```

When no results remain, `nextCursor` is absent. SEP-1686 is a historical record of the experimental tasks feature in the `2025-11-25` Model Context Protocol specification. The draft specification moves tasks into the `io.modelcontextprotocol/tasks` extension (SEP-2663).